Signing in to other apps with Claude has no off switch for owners on Claude Team and Enterprise plans. Owners can't turn the feature off, and they also can't limit which apps their users sign in to with a Claude account. The feature, which lets a user sign in to another app with their Claude account, is in beta.